The user has to see newly proposed detectors and checks before anything can be done with them. For that reason, once the propose-detectors workflow returns, Claude is told to save the return in the run's output directory as `$FRAUD_OUT_DIR/proposed-detectors.md` and to surface it to the user. This instruction is part of PROPOSE-DETECTORS.md, in the fraud-detection skill of Anthropic's anthropics/healthcare repository.